**Setting up Nextflow's container tool on an HPC system**

On a high-performance computing (HPC) system, a Nextflow setup can use Singularity. Ubuntu and Debian machines get it with `sudo apt-get install singularity-container`. The alternative route is conda, with `conda install -c conda-forge singularity`; note that the package name differs between the two routes. Both commands appear under the Singularity setup for HPC in the installation guide of the nextflow-development skill, which Anthropic publishes as part of its bio-research plugin.